**Troubleshooting: `content` is `null` after creating a memory on Amazon Bedrock**

**Symptom.** You call the beta Create a Memory endpoint of the Claude API on Amazon Bedrock (`POST /anthropic/v1/memory_stores/{memory_store_id}/memories`) with text in the request body. The call succeeds, but the returned `BetaManagedAgentsMemory` object has `content` set to `null`.

**Cause.** This is the expected result of the default view. The optional `view` query parameter, of type `BetaManagedAgentsMemoryView`, decides whether a `memory` or `memory_version` in a response carries its `content`. Its default depends on the operation. Retrieve operations default to `full`, which includes the text. List, create and update operations default to `basic`, under which `content` is `null`. A create request that says nothing about `view` therefore gets no text back.

**Fix, when you need the text echoed.** Add `view=full` to the query string of the create request:

```
https://bedrock.$AWS_REGION.amazonaws.com/anthropic/v1/memory_stores/$MEMORY_STORE_ID/memories?view=full
```

**Alternative, when you only want to track the memory.** Leave the default in place and read two other fields. `content_size_bytes` and `content_sha256` are always populated, with `basic` as well as with `full`. Record them from the create response; when a later response shows different values for the same memory, its content has changed, and you have learned that without downloading the text.

**Related surprise.** The same `null` appears in update and list responses, since those share the `basic` default. Code that was first tested against a retrieve call, where the default is `full`, may wrongly assume that every memory object arrives with its text.